Translators at a localization studio need the actual files of a company plugin so they can prepare a French edition. The developer helping them put the word `latest` into the download URL and got a `400` instead of files.

The Plugins API (Claude Enterprise only; Enterprise Admin API key with `read:plugins`) delivers a version's files at `GET /v1/organizations/plugins/{plugin_id}/versions/{version}/content`. The response is the stored `.zip` archive, with `Content-Type: application/zip`. This endpoint takes only a version ID, never `latest`, so the ID has to be found first.

Reading the plugin gives two candidates: `served_version_id`, the version members are served, and `latest_version_id`, the newest one. Requesting the `latest` version without `/content` also resolves the newest ID:

```
GET /v1/organizations/plugins/{plugin_id}/versions/latest
GET /v1/organizations/plugins/{plugin_id}/versions/pluginver_01Km7tL4pR9xF5sU2zV3jP6q/content
```

The `id` returned by the first request is what belongs in the second URL.